**Incident review (illustrative): a Claude API outage caused by the monthly spend cap**

*Summary.* In late August 2026, a support-ticket summarizer belonging to an organization on the Build usage tier stopped producing output. Every Messages API call returned HTTP 429.

*First diagnosis.* The on-call engineer saw the error type `rate_limit_error` and assumed the service was sending requests too quickly. Concurrency was lowered and the SDK's automatic retries were left running. Nothing recovered.

*Actual cause.* The organization had spent $1,000 USD that month, which is the Build tier's monthly spend cap, the most an organization on that tier can spend on the API in a calendar month. The caps for Start and Scale are $500 USD and $200,000 USD, and Custom tier organizations have no monthly cap, with limits arranged through their account team. The response body identified the cause:

```json
{
  "type": "error",
  "error": {
    "type": "rate_limit_error",
    "message": "You have reached your API usage limits: your organization has crossed its monthly API usage threshold, set based on your organization's API tier. You will regain access on 2026-09-01 at 00:00 UTC.",
    "details": { "error_code": "enforced_spend_limit_reached" }
  },
  "request_id": "req_018EeWyXxfu5pfWkrYcMdjWG"
}
```

*Why the first fix failed.* A spend-cap 429 shares its status code and error type with a rate limit error, but it carries no `retry-after` header, and retries of any kind fail until access resumes. Usage stays paused until 00:00 UTC on the first day of the next month unless the organization requests a higher limit sooner.

*Resolution.* The team requested a higher limit. Moving to a higher tier restores access, so service returned before September 1.

*Follow-up.* Alerting now reads `error.details.error_code` on Messages API errors and pages the billing owner when the value is `enforced_spend_limit_reached`.